A scoped claude.ai key is the credential for managing a Claude Enterprise organization by API. The primary owner creates it in claude.ai with the matching scopes, and it is used in place of an `sk-ant-admin` key. Keys of this kind call members and invites, usage and cost analytics (beta), and the Enterprise-only endpoints: groups and group members (read and write), custom-role reads, spend limits and the Claude Enterprise Analytics API. Current SDK releases place these under `client.beta.organization`, with accessors such as `.rbac_groups`, `.rbac_roles`, `.spend_limits` and `.analytics`.